Claude Opus 4.6 has a context window of 1M tokens. Its maximum output is 128K tokens, a limit that applies to the synchronous Messages API of the Claude Platform. For input, Claude Opus 4.6 takes both text and images, and what it returns is text. The Message Batches API has a separate, higher output limit in beta.